**Q: I'm new to Claude Code plugins. Is there a recommended order of steps for building a skill, or do people just start writing?**

There is a recommended order. The skill-development skill, part of the plugin-dev plugin in the GitHub repository anthropics/claude-plugins-official, sets out eight steps for creating a skill, which is a self-contained package of instructions and optional resources that extends Claude's capabilities:

1. Understand use cases
2. Plan resources
3. Create structure
4. Write SKILL.md
5. Add resources
6. Validate
7. Test
8. Iterate

Writing SKILL.md, the one file every skill must have, is the fourth step. It comes after the use cases are understood, the resources are planned and the directories exist. Validation, testing and iteration follow once the resources are added.